A Go or C# program that reads a project's data controls (beta, on the Claude API) looks for names that start with a capital letter: `RetiredKeys`, `RetiredBuckets` and `ExpiresAt`. Java and PHP code uses a lowercase first letter: `retiredKeys`, `retiredBuckets` and `expiresAt`. Both sets list keys and buckets that Enterprise Frontier Safeguards (EFS, beta) on Google Cloud's Agent Platform no longer uses for new data, plus the keep-until time. They are the SDK spellings of `retired_keys`, `retired_buckets` and `expires_at`.